**How to get a pull request past the Claude Approvals check**

Claude Approvals puts a check on the GitHub pull requests that it evaluates. These steps take you from a pending check to a merge.

1. **Find the status.** Open the **Conversation** tab and scroll to the list of checks at the bottom. Read the title, which is the text beside the name **Claude Approvals**. For the reasons behind it, look for Claude's comment in the conversation. Search earlier in the thread if needed, because Approvals updates the same comment in place as the result changes.

2. **Do what the title calls for.** Depending on the status, you might ask someone with write access to approve, fix the findings that Code Review posted, or wait for a review to finish. If Approvals is waiting for a person, GitHub shows the check among the pending checks with the label **Action required**. Observe mode, in which the check's title starts with **(observe mode)**, is the exception to that labeling.

3. **Read the numbers correctly.** In **Waiting on human review from any person (1/2)**, the first number is the approvals counted so far and the second is the approvals that the policy asks for. The author usually counts as one already. The title can omit "from any person", or it can name the people or team that a rule asks for. If it names people or a team without "any person", only their approvals are counted in the numbers.

4. **Read the title again.** It can change at the next evaluation, such as when someone approves or you push.

5. **Merge.** Once the check passes, merge as your repository's GitHub rules allow. Claude can also post an approving review where the policy allows it.